`metrics.md` is where qualifiers, units and definitions for eval metrics are written in the `/claude-api build-eval` workflow for Claude apps. Moving that detail there keeps each metric's `label` in `_state.json` short. A label should be 14 characters or fewer, since the full viewer's legend has limited width and truncates longer text with an ellipsis.